GDPR Art. 33, CCPA § 1798.100 and FTC Act § 5 are examples of references so stable and well known that they probably have not changed. When Claude cites such a statute or regulation from model knowledge in a privacy gap analysis, checking it before filing is still expected, but it ranks lower in priority. The reg-gap-analysis skill of the privacy-legal plugin, in Anthropic's claude-for-legal repository, labels these citations `[settled]`.